Before approving a trial, a finance director reads the results table in the README of Anthropic's code-modernization plugin for Claude Code and asks whether he can quote those counts as fixed figures.

He should read them as typical, not exact. The README explains that the same command can give different counts on a second run: the security scan of the osCommerce code found 48 confirmed findings and then 52. The numbers come from files written when the commands were run headlessly on public codebases while the plugin was built. Wherever a person had to decide, such as approving a plan or accepting a difference, the tester played that person.

Some runs stopped early because of the test machine, which refused to run any freshly compiled program and whose package index refused installs. The plugin said so and did not work around those limits.